**Adding a new API for an agent means editing two lists**

A developer connects a Claude Managed Agents (beta) agent to a new service, stores the key in a vault, lists the service's host on the credential, and finds that the sandbox still cannot get through. The missing step is on the environment, which decides what the sandbox can reach; under `limited` networking, that is the `allowed_hosts` list. The entry already made, in the credential's `networking` list, does not open the host by itself.